**Counting installs before the rollout**

A property-management software firm serves two landlord companies. For each one, an agent runs the firm's own reviewed rent-reconciliation scripts and also runs macros uploaded by outside bookkeepers. The lead developer hopes that one install, divided into four environments, will cover everything.

With self-hosted Claude Managed Agents, you run the server, its database, and the sandboxes. The boundary that isolates work is the whole deployment, and each deployment serves one tenant at one trust level. Environments inside a deployment don't keep trust levels apart, so the four-environment plan doesn't give the separation she wants.

Her firm has two tenants, the landlord companies, and two trust levels, trusted and untrusted code. That comes to four deployments. Each one gets its own database, server API key, and workers, the programs that run the agent's shell and file tools in sandboxes.